**Glossary of Access Transparency terms**

**Access Transparency.** A feature that gives an organization an audit record of human access to its data by Anthropic personnel, delivered through the Compliance API.

**`anthropic_access`.** The activity written to the organization's Compliance API Activity Feed each time an Anthropic employee views retained covered content while the feature is enabled. Anthropic's internal tools that can reach covered content are instrumented so that every view emits an event.

**Covered content.** Prompts and responses sent through the Claude Messages API or Claude Code sessions. Two lists narrow this definition. The APIs and features must be marked eligible for zero data retention (ZDR) in the feature eligibility table of Anthropic's data retention guide, and the product or platform must appear as covered in the Surface eligibility table. The feature's listed exclusions apply on top of both. Manual views of this content by Anthropic reviewers generate events.

**Reason code.** The published code under which human access takes place. Anthropic personnel access customer content only under such a code, and only for safety review or incident response.

**Automated processing.** Model serving, safety classifiers and abuse-detection pipelines. They handle content during normal operation and generate no `anthropic_access` events. The automated safety systems run in a secured pipeline that has no interactive human access.

**`cmek_preserve`.** A preservation record, and the single event that automated processing is able to initiate. CMEK stands for customer-managed encryption key.

**Transparency log (beta).** An append-only, signed record that makes events tamper-evident. Once an organization's log has been created, each event recorded afterward is also committed to it, and the organization can verify the log without relying on Anthropic's serving systems.